An architect's document-review tool has its Claude Managed Agents agent and environment in version control. The developer now looks for folders where he could also declare the uploaded blueprints, an API token and each review run.

No such folders exist. `ant apply` (Anthropic CLI, `ant` 2.18.0 or later) syncs agents, environments, skills, memory stores, vaults and deployments. It does not manage credentials, uploaded files or sessions, each of which has its own route:

- Credentials are added with `ant beta:vaults:credentials create` or an SDK.
- Files are uploaded with `ant files upload`, whose `--file` flag takes a bare path.
- Sessions are created per task, normally by application code through an SDK.

A session can also be started from the shell, with IDs read from `claude-lock.json`:

```sh
ant beta:sessions create --agent "$AGENT_ID" --environment-id "$ENV_ID" --title "Task"
```